EvenUp targets the document work of personal injury cases: demands, negotiation sheets, discovery responses and medical summaries. Each of these must be formatted correctly, factually airtight and toned to match the firm. Before EvenUp, Anthropic's case study says, the work was entirely manual. Paralegals at one Ohio-based firm built medical chronologies and totaled bills by hand, which took 8 to 15 hours per case. Emre Yamangil, Principal Machine Learning Engineer at EvenUp, described the records this way: "The same visit could be documented three different ways by three different providers."